Porting a Claude Managed Agents (beta) environment from Python to another SDK means renaming its networking fields. To list reachable hosts (`allowed_hosts`), Java and PHP use `allowedHosts`, while C# and Go use `AllowedHosts`. To permit package registries (`allow_package_managers`), write `allowPackageManagers` in Java and PHP or `AllowPackageManagers` in C# and Go. MCP server access (`allow_mcp_servers`) has four spellings: `allowMcpServers` in Java, `allowMCPServers` in PHP, `AllowMcpServers` in C#, and `AllowMCPServers` in Go.